**Briefing: capital calls and cash when Addepar is connected**

*Subject:* the alts-brief skill in Anthropic's Claude for Financial Advisors plugin, which prepares a meeting brief on a household's alternative investments. A capital call is a fund's request for part of the money an investor has committed.

**What Addepar supplies.** With Addepar connected, the skill takes two answers from it directly.

- *Upcoming capital activity* lists future-dated calls by fund and date. It arrives alongside the household's cash balances, so coverage is judged against real cash and not an estimate. It looks forward only and does not return calls that already happened.
- *Private-fund cash movements* match recent calls, contributions and distributions against actual cash-account activity. This answers "did that call clear?" rather than only "was it announced?" The skill relies on the platform's own matches. An unmatched item is reported as unmatched, and Claude is told not to pair it up.

**How an upcoming call is treated.** An upcoming call has not cleared. The brief never describes it as funded and never subtracts it from the reported cash balance, which remains the figure the platform returned. The comparison of upcoming calls with cash happens in the first flag of Step 4, which covers cash needed for upcoming calls.

**Where the call is recorded.** The Step 3 position table has one row per position and nine columns: Fund, Manager/Strategy, Commitment, Called-to-Date, NAV, Unfunded, Recent Activity, Lockup/Liquidity and As-of Date. Recent Activity lists the fund's calls and distributions from the lookback window first, then any upcoming call for that fund, marked upcoming with its amount and due date. The Step 4 flags cite these rows, so a call mentioned only elsewhere would leave the cash flag with no row to point at.